A Claude Code Analytics API call goes to the path `/v1/organizations/usage_report/claude_code` and puts a date in the `starting_at` query parameter. The Console Admin API key travels in the `x-api-key` header. In this cURL example, the key is read from the `ANTHROPIC_ADMIN_KEY` environment variable, the date is 2025-09-08, and the `anthropic-version` header is set to 2026-10-21:

```bash
curl "https://api.anthropic.com/v1/organizations/usage_report/claude_code?starting_at=2025-09-08" \
  -H "anthropic-version: 2026-10-21" \
  -H "x-api-key: $ANTHROPIC_ADMIN_KEY"
```